**Choosing how a Java or Rust client receives its Bedrock bearer token**

Claude on Amazon Bedrock's `bedrock-runtime` endpoint accepts a bearer token in place of AWS credentials. Anthropic's Java and Rust SDKs each have their own way to take that token.

Java offers two routes, both through `BedrockBackend` from the package `com.anthropic.bedrock.backends`. If the deployment sets the `AWS_BEARER_TOKEN_BEDROCK` environment variable, use `fromEnv()`. If the application holds the token itself, hand it to the backend builder together with a region.

```java
import com.anthropic.bedrock.backends.BedrockBackend;
import com.anthropic.client.AnthropicClient;
import com.anthropic.client.okhttp.AnthropicOkHttpClient;
import software.amazon.awssdk.regions.Region;

void main() {
    // Token taken from AWS_BEARER_TOKEN_BEDROCK
    AnthropicClient client = AnthropicOkHttpClient.builder()
        .backend(BedrockBackend.fromEnv())
        .build();

    // Token supplied in code
    client = AnthropicOkHttpClient.builder()
        .backend(BedrockBackend.builder()
            .apiKey("your-bearer-token")
            .region(Region.US_WEST_2)
            .build())
        .build();
}
```

Rust starts from `bedrock::ClientBuilder::from_env()` and sets the token with `.auth(...)`, wrapping it in `bedrock::Auth::ApiKey`. A client that calls a Claude model numbered 4.6 or lower, such as `us.anthropic.claude-opus-4-6-v1`, must also set the `anthropic-version` default header to `bedrock-2023-05-31`.

```rust
use anthropic::platforms::bedrock;

let client = bedrock::ClientBuilder::from_env()
    .auth(bedrock::Auth::ApiKey("your-bearer-token".into()))
    .region("us-west-2")
    // Required for models numbered 4.6 or lower
    .default_header("anthropic-version", "bedrock-2023-05-31")
    .build()?;
```

Either client sends requests through the Messages API, which `bedrock-runtime` supports along with prompt caching, thinking, citations, structured outputs and tool use. Several other API endpoints are absent on this endpoint: Message Batches, Models, Admin, Compliance, and Usage and Cost. A Java or Rust service that depends on batch submission, for example, can't get it through `bedrock-runtime` however it authenticates.